Rafael, an analyst, is testing a question-answering tool on a report that covers several departments. He asks about software defects and gets back a passage about lab research. He suspects a glitch, but the cause may be how the report was cut into pieces.

The Claude Academy course "Claude with Amazon Bedrock" illustrates this failure in RAG (Retrieval Augmented Generation), where retrieved pieces of a document, called chunks, are inserted into the prompt. Its example document has a medical research section and a software engineering section. With poor chunking, the question "How many bugs did engineers fix this year?" can pull up the medical research chunk, simply because that section uses the word "bug" in a different context.

Rafael should check which chunk entered his prompt, then revise his chunking strategy so chunks stay semantically coherent and useful when retrieved.